A teacher who receives a lesson plan as Word files should read about "Word document" as the one format in Claude's messages and should find no mention of, or link to, any `.html` file. Those `.html` files do exist, since the render command also writes them, but they stay out of the prose. This wording rule is part of the Word path instructions in `rendering/docx.md` of the `k12-lesson-plan-creation` skill, published in anthropics/k12-teacher-skills.